**Our hosts sit behind a firewall that only lets traffic out. Which kind of self-hosted Claude Managed Agents worker can run there?**

Run an always-on worker. In self-hosted Managed Agents (beta, header `managed-agents-2026-04-01`), always-on describes a long-running process that polls the work queue continuously and claims work from it. Every request that the process makes is outbound HTTPS, so you expose no endpoint to Anthropic.

The other way to claim work, the webhook-triggered worker, does not suit that network, because it depends on a webhook endpoint that Anthropic can reach. The cost of always-on is a poller that keeps running even when the queue is empty. Both the `ant` CLI and the Python, TypeScript and Go SDK workers support always-on polling.